Tomás, a computer science student, has cloned Anthropic's agent-sdk-workshop repository and opened the `02-breakouts/chief-of-staff` folder. He is hunting for a script inside it to launch and does not know what to ask the agent first.

The Chief of Staff breakout, an exercise in building an agent that handles an executive's calendar, briefings and drafts, is launched from the repo root rather than from its own folder:

```bash
./workshop breakout chief-of-staff
```

He does not need a task prepared. Pressing Enter runs the default task, which is board meeting prep for the startup CEO in the scenario. When he wants something different, he types his own task instead, for example the suggested test prompt "Prep me for the Ironvane Freight Systems call on Thursday."